**Question:** Long agent run, dozens of tool calls, token limit getting close. Is there something built into the Claude Platform that trims the old tool traffic for me?

**Answer:** Context editing was built for that case. It launched in beta on September 29, 2025, providing strategies that automatically manage conversation context. The initial release supported clearing older tool results and tool calls when a conversation approached token limits, so the calls were covered along with their results. Thinking blocks were a later addition: on October 28, 2025, Anthropic expanded context editing with thinking block clearing, identified as `clear_thinking_20251015`. For a run dominated by tool calls, the strategy from the first release is the relevant one.